**Q: We're moving our MCP server to spec 2026-07-28 so Claude can show our forms. I assume we can drop the older protocol versions now?**

Keep them. Version 2026-07-28 is the right target for elicitation, the Model Context Protocol (MCP) feature that lets a server ask the person for input through a form or link. But some Claude connections use the older `initialize` handshake without first asking which versions you support, and a server that speaks only 2026-07-28 can't answer them. Serve the older versions from the same endpoint as the new one. On connections that use 2025-11-25 or earlier, don't rely on forms or links appearing in Claude.